A run that scored a perfect 1.0 can still list a grader with `passed: false`, and that is not a scoring bug in Claude Code's `claude plugin eval`. It happens in two-arm runs, which test each case with the plugin loaded and again without it as a baseline. The failing pass/fail check was deliberately left out of the score. To confirm this, look at the grader's `scored` field, which is `false`.